**Cloud session in Claude Code. Where do I launch one? Browser only?**

No, the browser is one of four entry points. A cloud session, meaning a Claude Code session that runs on cloud infrastructure with code from your GitHub repositories, can be started from any of these:

- Claude Desktop
- Claude Code on the web, at claude.ai/code
- Claude Mobile
- Your terminal

From the terminal, add the `--cloud` flag:

```
claude --cloud
```

Whichever route you pick, the session itself runs in the cloud and not on the device you used to start it.